Dmitri maintains the layer of an open-source library that moves messages between AI applications and tool servers. A contributor proposes adding hooks there for every interaction style, reasoning that a future version of the standard might add a style and force a rewrite.

According to the Model Context Protocol (MCP) specification, revision 2026-07-28, such hooks are unnecessary for that purpose. Transports, which differ only in how messages are framed and delivered, carry new message patterns without changes. The reason is that a pattern, meaning a way for client and server to compose messages into an interaction, is expressed entirely in terms of JSON-RPC requests, responses and notifications. A new pattern is a new arrangement of those same three message kinds.

Dmitri declines the proposal and keeps his transport code focused on framing and delivering requests, responses and notifications.